A rollback switch is part of every release at a company that makes a garden-design chat app. This release moves live conversations from Claude Fable 5.1 to Claude Fable 5.2 on the Claude API, and the developer asks whether flipping the switch back is harmless for a chat that is half finished.

The two directions differ. Going forward, Claude Fable 5.2 reads the thinking blocks (the reasoning carried in conversation history) of earlier models on the Claude API and, where offered, Google Cloud Vertex AI. In-progress designs can be upgraded with their reasoning readable.

Going back, no model released earlier can read Claude Fable 5.2's thinking blocks, and that includes Claude Fable 5.1. She can limit the rollback to new conversations and let those already on `claude-fable-5-2` finish there, so that their reasoning stays usable.